An IT administrator at a game studio copied the Bedrock address from the laptops' existing Claude Code configuration into the company's central admin page. The two values match exactly, yet Claude Code in the terminal ignores the central setup.

Leftover variables are the likely cause. The Enterprise Admin Console defines the provider connection on its **Connection** page, and each computer can still carry managed settings of its own. When those managed settings hold the same address as the console's base URL, two variables have to come out of them: `ANTHROPIC_CUSTOM_HEADERS` and `CLAUDE_CODE_SKIP_BEDROCK_AUTH`. An organization on a provider other than Bedrock removes the same variable for its own provider. While either one stays beside the matching address, Claude Code doesn't use the console connection. The administrator deletes both variables from the managed settings and can leave the matching address where it is.